A reviewer of anthropics/anthropic-sdk-rust opens a pull request with three habits she wants to question. The sample program force-unwraps its results, a helper compares text against a few fixed words, and the error wording sits in constants at the top of the file.

The style notes in the repository's CLAUDE.md cover all three for the Anthropic SDK for Rust. Examples use `?`, not `unwrap`. A value from a set that is known is an enum, not a string that code compares. A message is written where it is printed or returned, not in a `const`. She asks the author to replace each `unwrap` in the example with `?`, to define an enum for the fixed words, and to move each message to the line that prints or returns it.